Claude's Managed Agents selects between two thinking modes by looking at the generation of the agent's model. With a Claude 4.5 model, it turns on manual thinking, where reasoning runs against a token budget that the platform fixes and the developer cannot alter. With any newer model, it uses adaptive thinking, which involves no budget set by the developer. In neither case is extended thinking with `budget_tokens` available as a setting, and effort is the control to use instead.